After weeks of having his emails drafted, a recruiter notices that the drafts sound like him, and he asks where that knowledge of his tone is held. Claude for Outlook keeps it on his device in an IndexedDB database called `claude-mail-style`. The database contains three things: the learned writing style, draft preferences, and a scratchpad.

Among the Claude for M365 add-ins, only Claude for Outlook uses `claude-mail-style`. It is scoped to one user, so a colleague who reaches the same store on that device does not share his writing style guide. Because the data sits in local browser storage, it does not sync to his other devices or browsers, and Anthropic does not back it up.